**I've built plenty of REST clients, so I assumed that updating a service account in the Claude API would be a PATCH or PUT on its ID. Is that right?**

Not for this API. Update Service Account in the Claude API uses `POST` on the path that contains the service account's ID. Retrieving that single service account uses `GET` on the same path:

```
GET  /v1/organizations/service_accounts/{service_account_id}
POST /v1/organizations/service_accounts/{service_account_id}
```

Replace `{service_account_id}` with the ID of the service account you want to read or change. Both the get and the update need an OAuth access token with the `org:admin` scope, which comes from `ant auth login --scope org:admin` or a workload identity federation rule. An Admin API key is not accepted on either call.